**Changing an agent's definition without touching the Ruby app**

Consider a team whose Ruby application starts Claude Managed Agents sessions and now wants a revised agent definition. In the recommended workflow, that definition sits in a file under version control, as do the environment definitions. Creating and updating these resources is control plane work, and it belongs to the CLI. The application keeps to the data plane, opening sessions with the agent ID that it has stored. The team edits the file and syncs it by running `ant apply`.